**Where the research agent demo keeps its advanced PDF material**

When the main instructions of the pdf skill do not cover a PDF feature or library, the multi-agent research system in Anthropic's anthropics/claude-agent-sdk-demos repository has a companion file for it. That file collects advanced processing features, detailed worked examples and extra libraries, such as page rendering in Python and document creation in JavaScript. It sits at `research-agent/.claude/skills/pdf/REFERENCE.md` and carries the heading "PDF Processing Advanced Reference".